**Everyone on my team says "the server certificate" when they talk about MCP tunnels in Claude Enterprise. Which server do they mean, and where does the certificate come from?**

They mean the proxy. The tunnel stack that you deploy includes a proxy, and the server certificate is the certificate for that proxy.

Who issues and renews it depends on the certificate option you choose:

| Option | Issues and renews the server certificate |
| --- | --- |
| Setup token | The stack's setup component |
| Your own CA | The stack's setup component |
| Your own server certificate | You |

CA stands for certificate authority. Creating your own CA doesn't by itself make the proxy's certificate your task; only the third option does.